**Get Per-User Cost (Legacy)**

Get Per-User Cost, part of the beta organization Analytics API on the Claude platform, returns cost in USD per user across a date range. The endpoint is marked Legacy and is reached with GET:

```
GET /v1/organizations/analytics/user_cost_report
```

A parallel endpoint, Get Per-User Token Usage at `/v1/organizations/analytics/user_usage_report`, gives per-user token usage instead of cost and is likewise Legacy.